# Side by Side: One Memory Directory, Two Ways to Create It

A self-hosted worker for Claude Managed Agents (beta on the Claude API) downloads a session's memory stores, the lasting homes of an agent's memories, into directories under `/mnt/memory`. Whatever the host, you prepare only that parent directory and make it writable by the worker's user. The directory for each store is the worker's to create, never yours.

| | Host such as Linux | macOS host |
|---|---|---|
| Can `mkdir` create `/mnt`? | Yes | No, the root volume is read-only |
| Where `memory` is created | `/mnt/memory` | `/System/Volumes/Data/mnt/memory`, on the writable data volume |
| What `/mnt` is | A directory | A symbolic link to `/System/Volumes/Data/mnt`, defined by a line in `/etc/synthetic.conf` |

Outside macOS, one command run before the worker starts is enough:

```bash
sudo mkdir -p /mnt/memory && sudo chown "$USER" /mnt/memory
```

A Mac skips that command and begins with this one, followed by the `synthetic.conf` line and the creation of the link. All of these steps need administrator rights.

```bash
sudo mkdir -p /System/Volumes/Data/mnt/memory && sudo chown "$USER" /System/Volumes/Data/mnt/memory
```

`$USER` is the name of whoever types the command. If the worker runs as someone else, put that user's name in place of `"$USER"` so that the worker's user ends up as the owner.

Letter case is the remaining difference. macOS volumes are case-insensitive by default, so memory paths such as `Clients.md` and `clients.md` collide there. Anthropic recommends a case-sensitive filesystem, where paths that differ only in case stay separate.